# Briefing for non-lawyers: the gate before board minutes are adopted

**Subject:** Step 4.5 of the board-minutes skill in the corporate-legal plugin (Anthropic's claude-for-legal repository)

**What the step is.** Step 4.5 is a consequential-action gate, a required confirmation before a step with legal effect. Before minutes are adopted as final, the skill has Claude read `## Who's using this` in `~/.claude/plugins/config/claude-for-legal/corporate-legal/CLAUDE.md`. If the Role is Non-lawyer, Claude asks whether an attorney has reviewed the draft.

**Why it exists.** The skill explains that adoption makes minutes the official record of what the board decided and the primary evidence of authorization for the actions taken at the meeting.

**What it blocks.** Claude is told not to produce the final adoption-ready version without an explicit yes. A version marked DRAFT for attorney review is fine.

**If the answer is no.** The skill supplies a brief to bring to an attorney, in five parts:

- What was decided: resolutions, votes and who was present
- What the draft captures and what is still a placeholder
- Open questions, such as flagged attendance, quorum or conflict notes
- What could go wrong: misstated resolutions, missing disclosures, quorum defects, privilege leakage in discussion summaries
- What to ask: whether the discussion depth is right for this board's practice, whether exec-session notes are properly segregated, and whether any items need more documentation

**If you need to find a lawyer.** The skill points to the professional regulator for a referral service. It names the state bar in the US, the SRA or Bar Standards Board in England & Wales, and the Law Society in Scotland, Northern Ireland, Ireland, Canada or Australia. Elsewhere, it refers to the jurisdiction's equivalent.